**Q: CSV uploaded to three chats, code execution on in all of them. One Delete file call enough?** Claude Enterprise, Compliance API.

**A:** No. When a file is uploaded to a chat that has code execution on, the chat keeps a copy for running code, and Delete file does not remove that copy. It goes away only when you delete each chat that uses the file, so in your case that means three chat deletes. Each needs a Compliance Access Key with `delete:compliance_user_data`, and each permanently deletes the chat, its messages, and its attached files:

```bash
curl --fail-with-body -sS -X DELETE \
  "https://api.anthropic.com/v1/compliance/apps/chats/claude_chat_01H5CWunD7RpVJ5bHa8RCkja" \
  -H "x-api-key: $ANTHROPIC_COMPLIANCE_ACCESS_KEY" \
  -H "anthropic-version: 2026-10-21"
```